An author uploads a revised `sales-operations` Agent Skill and wants to confirm it works while live agents carry on unchanged. The enterprise setup that allows this has the test environment follow the newest version, so the revision gets validated there, while production remains pinned to a specific version until the new one is promoted. This split, latest for development and testing and pinned for production, is part of the recommended versioning strategy for Agent Skills.